"Giving Claude Code Eyes: Building a Local Video Intelligence Pipeline" is the title of a Code with Claude session listed on claude.com. Its description gives two topics. The first is extending Claude Code's capabilities so that it can be used to create marketing assets and documentation. The second is a "council" of Claude Code instances, meaning several instances of Claude Code working together.